When reporters move between desks at a regional newsroom, someone must pull them out of the sports team's area and put them in the investigations team's. The newsroom's Claude Console organization has one workspace per desk, and a developer wants to automate the shuffle.

Workspace membership is handled by three Admin API requests:

```
POST   /v1/organizations/workspaces/{workspace_id}/members
POST   /v1/organizations/workspaces/{workspace_id}/members/{user_id}
DELETE /v1/organizations/workspaces/{workspace_id}/members/{user_id}
```

In order, they add a member to a workspace, change that member's role there, and remove the member. All go to `https://api.anthropic.com`. A desk transfer uses the `DELETE` on the old workspace and the first `POST` on the new one.

Each of these alters who has access, which makes it a sensitive action. The default credential for sensitive actions is a short-lived access token with the `org:admin` scope, so the script should be built around a token and not an API key.